A parking app's agent asks the backend for garage occupancy. On a flaky connection, the backend sometimes resends the numbers that it already delivered, then waits for a signal that the agent has settled. Some of those workers now hang until they are killed.

The signal is the `session.status_idle` event. In self-hosted Claude Managed Agents 0.20.0, a repeated answer might get no idle event. This covers approving, denying or sending a result for a tool call that is already closed, and the resent occupancy figures are such a result.

The backend shouldn't wait for `session.status_idle` after answering a closed call. One approach is for the worker to record which calls it has answered and skip the wait on a resend. Clients written for 0.18.0 that answer tool calls might need this change.